Every time she adjusts the wording sent to Claude, a QA engineer at a travel startup pastes a handful of sample requests in by hand and skims the answers. It is slow, and she is unsure which fix to try next.

What replaces her manual routine is prompt evaluation, which means automated testing of prompts. Claude Academy's "Claude with Amazon Bedrock" course presents evaluation as the step that leads into prompt engineering, the work of improving a prompt for more reliable, higher-quality outputs. One of the practices it leads to is structuring a prompt with XML tags.

For her itinerary prompt, the order is to set up automated tests first and see how the present wording performs. She then applies a practice such as XML-tag structure and runs the evaluation again to verify that performance improved.